A founder preparing to launch a scheduling app wants to understand a competing app in detail: what it can do, what it costs at each level, and what its users say about it. In the research-agent demo from Anthropic's claude-agent-sdk-demos repository, the `/competitive-analysis` command handles this in its second framework part, Product/Service Analysis. The part names four topics:

- key features and capabilities
- the technology stack, with the condition "if relevant"
- pricing strategy and tiers
- user experience and reviews

The condition on the technology stack means it is included only where it matters to the product under study. The founder passes the competing app's name to the command, which accepts a product name as well as a company name.